**Change request: letting a Claude Managed Agents agent read the web (Java SDK)**

*Request.* Our agent summarizes the public changelogs of three libraries we depend on. It has to fetch those pages, so the job as described needs the web.

*Current state.* The agent follows Anthropic's minimal Java example, which disables both web tools, `web_fetch` and `web_search`. That is the right starting point. Either tool should get `enabled` set to true only when the stated job needs the web, and an agent described as general-purpose or open-ended keeps both off.

*Change.* The URLs are known in advance, so fetching is switched on and searching stays off:

```java
var toolset = BetaManagedAgentsAgentToolset20260401Params.builder()
    .defaultConfig(BetaManagedAgentsAgentToolsetDefaultConfigParams.builder()
        .permissionPolicy(BetaManagedAgentsAutoPolicy.builder().build())
        .build())
    .addConfig(BetaManagedAgentsWebFetchToolConfigParams.builder().enabled(true).build())
    .addConfig(BetaManagedAgentsWebSearchToolConfigParams.builder().enabled(false).build())
    .build();
```

The only edit is `.enabled(false)` becoming `.enabled(true)` on the web fetch builder. A job that also needed search would make the same edit on `BetaManagedAgentsWebSearchToolConfigParams.builder()`. The `auto` permission policy in this code needs Java SDK 2.63.0 or newer and can pause a tool call for approval.

*Where it plugs in.* `BetaManagedAgentsAgentToolset20260401Params` is the class for the agent toolset. Its builder takes one `.defaultConfig(...)` plus one `.addConfig(...)` call per tool config, and the built value goes to `.addTool(...)` on `AgentCreateParams.builder()`, whose result is passed to `client.beta().agents().create(...)`.

*Imports.* Nothing new is needed. The toolset class, both web config classes, `BetaManagedAgentsAutoPolicy` and `BetaManagedAgentsModel` come from `com.anthropic.models.beta.agents`. The session classes, namely `SessionCreateParams`, `BetaManagedAgentsAgentParams` and `BetaManagedAgentsSessionAsyncToolsEnabledParams`, live in `com.anthropic.models.beta.sessions` and are untouched by this change.